**Decision guide: which Anthropic reference answers your question about Claude Mythos 5.1?**

Questions that come up before adopting Claude Mythos 5.1 (`claude-mythos-5-1` on the Claude API) have their answers in different places. Start from what you need to know.

**If you want to know how the model was evaluated for safety,** read the system card at https://www.anthropic.com/claude-fable-5-1-mythos-5-1-system-card. It reports safety evaluations and deployment decisions, and Claude Mythos 5.1 shares it with Claude Fable 5.1. The two are the same model, with Claude Mythos 5.1 offered only to organizations verified through Anthropic's verification programs, such as the Cyber Verification Program.

**If you are weighing costs across models,** open the Pricing page on Claude Platform (https://platform.claude.com/docs/en/about-claude/pricing). It carries Anthropic's full Claude price list, with batch discounts and prompt caching rates included. Base prices per million input and output tokens are $10 / $50 on Claude Mythos 5.1, $8 / $40 on Claude Fable 5.2 and $2 / $10 on Claude Sonnet 5.6. Look up caching for each model separately, since a cache read costs 2.5% of the base input price on Claude Mythos 5.1 and 5% on Claude Sonnet 5.6.

**If you are unsure what a model string refers to,** use "Model IDs and versioning" (https://platform.claude.com/docs/en/about-claude/models/model-ids-and-versions). It covers the three concepts behind Claude naming and versions: model IDs, aliases and pinned snapshots.

**If you need access,** apply to the verification program that covers your use case.

**If you want the current Mythos model,** that is Claude Mythos 5.2, and a migration guide describes what changes when moving to it from Claude Mythos 5.1.